**Self-test: specialist teams in Claude Managed Agents (beta)**

Each exercise describes a multiagent session in which a lead agent delegates to specialist agents. Decide before reading the answer.

**1. A lead spawns a reviewer, a test writer and copies of itself. Its workflow runs, meant for many-piece work, should use the reviewer alone. Is that possible?**
Yes. The `multiagent_20261001` config gives `subagents` and `workflows` separate `predefined_agents` lists and separate `inline_agents` settings. The reviewer's ID goes in both lists; the test writer's ID and `{"type": "self"}` go only under `subagents`.

**2. A specialist's `description` reads "Reviews code." What is missing?**
The lead selects agents from their names and descriptions, and this one omits the specialty, the inputs and the report. A fuller version names concurrency bugs as the target, requests the changed paths and the invariants, promises file:line evidence and mentions that several can review the same change independently.

**3. Three reviewers have reported on the lead's change. May the lead apply every suggestion straight away?**
Not under a `system` prompt written for code review. After making the change and briefing the three reviewers and the test writer in parallel, the lead merges and de-duplicates the findings, then checks each against the code. It fixes what holds up, has the test writer re-run, and reserves design decisions and the final summary for itself.

**4. A batch of documents must become one table. Which roles are needed?**
A fast extractor, for example on Claude Haiku 5.5, produces a JSON file for each document. A verifier compares every file with its source. The lead applies the corrections and saves the finished table in `/mnt/session/outputs/`.